Flagged cases from automated safety monitoring, called Safety Cases, go either to a small, specialized team at Anthropic or to the customer's team when a Claude Platform workspace uses Anthropic-managed storage. An organization that prefers not to have Anthropic's reviewers involved can turn off Anthropic Human Review, a step that can also turn on Access Transparency. The option comes from Enterprise Data Controls, which the organization receives by accepting the terms it shares with Enterprise Frontier Safeguards (EFS), a beta offering.